**Choosing between text, image and state when answering a browser call**

Most browser calls from Claude are answered with a `text` block, which can be the call's output or a brief confirmation such as `Clicked element ref_2.` There are two exceptions. A picture is mandatory for just two members, `zoom` and `screenshot`, and it goes in an `image` block. Managing tabs through `new_tab`, `switch_tab`, `close_tab` or `list_tabs` calls for a single `browser_state` block and nothing else. These rules define successful results for the Claude API's browser use tool.